# Describing a drug in a study protocol

In the clinical-trial-protocol skill, part of Anthropic's anthropics/healthcare repository, Step 3 describes a drug or biologic in subsection 6.1 by moving from what the product is to how it acts.

Identification comes first: the generic name, the trade name where one applies, the manufacturer and the regulatory status. For an FDA-approved drug the status lists approved indications and the approval date. For an investigational drug it gives the IND number if known and the status of the IND application, IND being the drug pathway the skill supports. The formulation is then set out by dosage form, strengths, active ingredients, excipients (the inactive ingredients), appearance and packaging.

The mechanism of action proceeds outward in scale. The biological target may be a receptor, enzyme, pathway or cell type, and the drug may interact with it as an agonist, antagonist or inhibitor. Downstream cellular effects lead to tissue-level effects and then to clinical effects. The account also explains why the mechanism matters to the pathophysiology of the disease, citing preclinical and clinical data in support.

Pharmacokinetics is summarized if known, under four headings. Absorption covers route-specific bioavailability, Tmax (time to peak concentration) and food effects. Distribution covers volume of distribution (Vd), protein binding as a percentage, and tissue distribution. Metabolism covers CYP450 isoforms, active metabolites and the potential for drug-drug interactions. Excretion covers elimination half-life (t1/2), the renal or hepatic route of elimination, and considerations for impairment.

Pharmacodynamics, likewise included if known, reports the dose-response relationship, the time course of effect, target engagement biomarkers and the duration of action.